**Q: Once we configure our own OpenTelemetry collector, Claude for M365 stops sending any telemetry to Anthropic, correct?**

Not entirely. While the add-in has your custom collector's settings loaded, traces and logs go only to that collector, but metrics still go to Anthropic.

There are also gaps for a collector set in the claude.ai admin console. Until that collector has loaded, traces and logs go to Anthropic. The same happens after a read of the collector setting fails, and it lasts until a later read succeeds. During those periods the data passes through the allowlist filter, which removes every unlisted field, so conversation text, document contents, file names, and the names of connectors and their tools are excluded.